**I'm new to the Claude API's plugin endpoints. What installation preferences can a plugin have, and who can an installation be aimed at?**

The organization Plugins resource defines a type for each. `PluginInstallationPreference` is a string with four possible values: `"auto_install"`, `"available"`, `"not_available"` or `"required"`. `PluginInstallationTarget` is one of two objects: `PluginTargetOrganization` or `PluginTargetRBACGroup`, meaning the whole organization or one RBAC (role-based access control) Group.

```
PluginInstallationPreference = "auto_install" or "available" or "not_available" or "required"
PluginInstallationTarget = PluginTargetOrganization or PluginTargetRBACGroup
```

An individual member is not among the installation targets. The single-member type, `PluginTargetOrganizationMember`, appears in the separate `PluginShareTarget` type instead.